A real-estate listings site is extending its GitHub Actions job from three minutes to most of an afternoon, with Claude API calls throughout. The job collects GitHub's signed login token once, at the top, and the developer wonders whether once is enough.

It isn't for a job that runs longer than the Anthropic access token's lifetime. In Workload Identity Federation (WIF), the Anthropic SDK exchanges GitHub's identity token (a JWT) for an access token and rereads `ANTHROPIC_IDENTITY_TOKEN_FILE` on every refresh. GitHub's JWT expires roughly 5 minutes after issuance. The endpoint in `ACTIONS_ID_TOKEN_REQUEST_URL`, however, works for the entire job, so a new JWT is available at any point:

```bash
curl -sS -H "Authorization: Bearer $ACTIONS_ID_TOKEN_REQUEST_TOKEN" \
  "$ACTIONS_ID_TOKEN_REQUEST_URL&audience=https://api.anthropic.com" \
  | jq -r .value > "$ANTHROPIC_IDENTITY_TOKEN_FILE"
```

The developer repeats this fetch periodically, or wraps it in a background loop, so that the file holds a current JWT when the SDK refreshes.